"Show me this week's messages, latest at the top," asks the operations lead at a hotel chain. The developer's admin page currently downloads an entire claude.ai chat, throws away older messages in code and reverses what is left.

The Compliance API's Get chat messages endpoint accepts parameters for both steps. It takes range bounds on two timestamps, `created_at.*` and `updated_at.*`, each with the suffixes `gt`, `gte`, `lt` and `lte`. An `order` parameter takes `asc` or `desc`.

```bash
curl --fail-with-body -sS -G \
  "https://api.anthropic.com/v1/compliance/apps/chats/$CHAT_ID/messages" \
  -H "x-api-key: $ANTHROPIC_COMPLIANCE_ACCESS_KEY" \
  -H "anthropic-version: 2026-10-21" \
  --data-urlencode "created_at.gte=2026-04-06T00:00:00Z" \
  --data-urlencode "created_at.lt=2026-04-13T00:00:00Z" \
  --data-urlencode "order=desc"
```

Here `gte` includes the start of the week and `lt` excludes the start of the next one. The hotel chain must be a Claude Enterprise organization, and the key must be a Compliance Access Key with the `read:compliance_user_data` scope; Admin API keys receive 403 Forbidden.